# Review questions: running a self-hosted worker through AWS or Google Cloud

These questions cover self-hosted sandboxes in Claude Managed Agents (beta). The environment worker is the process on your infrastructure that takes sessions from a `self_hosted` environment's queue and executes tool calls.

**Can a Claude Console environment key be reused on a cloud platform?**
No. On Claude Platform on AWS and on Claude Models on Google Cloud (Anthropic managed), such keys don't work. The worker uses that platform's credentials, and calls from your own machine use them too, replacing the Claude API key.

**How can an AWS worker authenticate?**
Through AWS IAM (SigV4), or with an API key generated in the AWS Console.

**Is attaching `AnthropicSelfHostedEnvironmentAccess` enough?**
No. The worker's IAM principal needs that managed policy plus `sts:GetWebIdentityToken` and `sts:TagGetWebIdentityToken`. You grant those two AWS STS actions in your own policy.

**Which prebuilt worker runs on Google Cloud?**
None; you write one. It calls the Environments Work endpoints directly with Google Cloud credentials and is given the environment ID. Skip the environment key and skip installing and starting the `ant` worker, but keep the `ant` CLI or the SDK on your own machine.

**Which Google Cloud role does it need?**
Grant its identity `roles/claude.user` on the project, which covers all worker permissions. Those credentials must stay out of reach of the agent's tool calls.

**May two custom Google Cloud workers share an ID?**
No. Each worker gets an ID used by no other and repeats it in the `Anthropic-Worker-ID` header whenever it polls for work. A worker that omits the header is left out of the `workers_polling` count used to verify the connection.